# Comparing the "manage" tools with their counterparts in Supermetrics Marketing Analytics

Supermetrics Marketing Analytics is a Claude marketplace plugin for analyzing and managing ad campaigns and social media, including PPC (pay-per-click), SEO (search engine optimization), ecommerce and social media analytics. Its listing shows 23 tools. Six of them start with `manage_`, and most of those six share a subject with a tool whose name contains `get` or `read`.

| Subject in the name | Management tool | Tool named with `get` or `read` |
|---|---|---|
| Campaigns | `manage_campaign` | `campaign_and_resource_get` |
| Dashboards | `manage_dashboards` | `get_dashboards` |
| Business context | `manage_business_context` | `get_business_context` |
| Audits and monitors | `manage_audits_and_monitors` | `read_audits_and_monitors` |
| User and team | `manage_user_and_team` | `get_user_and_team` |
| Social media | `manage_social_media` | none with a matching name |

The naming is not uniform. Three counterparts begin with `get_`, the audits and monitors tool begins with `read_`, and `campaign_and_resource_get` puts the verb last.

Dashboards have both a management tool and a `get_` tool, and they also feature in the plugin's description: according to the listing, users can share Claude-generated live dashboards.

Several tools stand outside these pairs. They include `get_today`, `creative_picker`, `marketing_utilities` and `supermetrics_guide`, along with two whose names point to support, `get_support_tickets` and `contact_supermetrics`.